**One machine or a fleet: choosing how to deliver a configuration**

Rolling a third-party inference configuration out to many Claude Desktop devices calls for files that an MDM (mobile device management) system or a bootstrap server can distribute. The in-app configuration window produces them from its **Export** menu. An evaluation or pilot on a single machine is simpler, because the window can save the settings on that device alone and relaunch the app with them. The control for that local path is **Apply Changes**.